**Q: When does the TRES contacts import compare my file against what's already in the address book?**

Only when the import has 50 or more rows. At that size, the tres-import-contacts skill in the TRES Finance plugin for Claude Code fetches the current TRES address book to find which addresses already have labels, which helps you see what will be created and what will be updated. For imports under 50 rows, it skips the check and goes straight to importing. The stated reason is speed: fetching the entire address book for a handful of contacts adds unnecessary delay.